**Tracking closed calls in a Managed Agents async tools client**

A set of closed call IDs lets a client respect calls that the Claude Managed Agents server closed early in a session with async tools. In Python:

```python
closed: set[str] = set()

def note_result(event) -> None:
    if event.type == "user.custom_tool_result":
        closed.add(event.custom_tool_use_id)
    elif event.type in ("agent.tool_result", "user.tool_result"):
        closed.add(event.tool_use_id)
    elif event.type == "agent.mcp_tool_result":
        closed.add(event.mcp_tool_use_id)
```

Skip any call already in `closed` or whose thread has terminated. A copy of a subagent call's closing result usually reaches the primary stream, occasionally ahead of the call's event. Your code isn't stopped by a close, so recheck before each irreversible step. A self-hosted worker can still run a closed call.